On a whiteboard, the developer of a knitting-pattern assistant sketches how a new rule ("use metric needle sizes from here on") reaches Claude in the middle of a chat. She draws a separate box labeled "instruction store" on the API side and asks what it is called.

The box can be erased. A mid-conversation system message is a request-shape capability of the Messages API, meaning it is part of how the request is laid out. She appends a `{"role": "system"}` message to `messages` after the knitter's latest `user` turn and sends the request to `/v1/messages` on a supported model such as Claude Haiku 5.5. It flows through the standard inference path, and nothing is stored server-side after the response.

The feature is eligible for zero data retention, but that eligibility still has restrictions for Covered Models.